# Questions and Answers: Containing and Improving a Computer Use Agent

These answers follow the README of the Anthropic Computer Use Demo, a reference project in anthropics/claude-quickstarts in which Claude controls a desktop computer.

**Can something on the screen redirect the agent?**
In some circumstances, yes. The README warns that Claude will sometimes follow commands found in content even when they conflict with the user's instructions, and it does not limit the warning to a named model version. Text on a webpage or instructions contained in an image may override the user or lead to mistakes. To avoid this risk, called prompt injection, the README suggests keeping Claude isolated from sensitive data and actions.

**Where should the agent run?**
The suggestion is a dedicated virtual machine or container with minimal privileges, in order to prevent direct system attacks or accidents.

**Should the model be given account logins?**
The README advises against it. Withholding sensitive data such as account login information is its precaution against information theft.

**How much of the internet should be reachable?**
It recommends considering an allowlist of domains, which reduces exposure to malicious content.

**Where are patterns for reliability and cost shown?**
For production-readiness patterns, the README points to a separate project, the Computer Use Best Practices quickstart. That project demonstrates a sandboxed shell, trajectory recording, explicit tool definitions and batched tool calls, together with image sizing and pruning, prompt caching and server-side compaction. These are presented as common patterns for making computer-use agents more reliable and cost-effective.

**Does that quickstart use a container?**
No. It runs natively on macOS, and it is paired with Anthropic's computer-use best-practices guide.